**Checking a catalog of add-ons with a script**

Every Friday, Tomás, a release engineer, opens his team's catalog of add-ons and reads through it by eye, hoping to catch mistakes. Some weeks he is handed a packaged file, and other weeks he is pointed to a code repository.

The catalog is a plugin marketplace, and the Anthropic Python SDK has a validation method for each form under `client.organization.plugin_marketplaces`. For an archive, `validate_archive(**params)` calls POST /v1/organizations/plugin_marketplaces/validate_archive. For a repository, `validate_repository(**params)` calls POST /v1/organizations/plugin_marketplaces/validate_repository.

```python
# client is the SDK client; each dict holds that request's keyword arguments
report = client.organization.plugin_marketplaces.validate_archive(**archive_params)
report = client.organization.plugin_marketplaces.validate_repository(**repo_params)
```

Both methods return the same type, `PluginMarketplaceValidationReport`, so Tomás can write one function that handles either report. Neither path contains a marketplace ID; the input goes in the keyword parameters.